`docker-compose.egress.yml` is the Compose file for the egress gateway (`cma-egress`) in self-hosted Claude Managed Agents. Load it, along with a comma-separated host list, through `.env` in the directory that holds `docker-compose.yml`:

```bash
echo 'CMA_EGRESS__ALLOWED_HOSTNAMES=api.github.com' >> .env
echo 'COMPOSE_FILE=docker-compose.yml:docker-compose.egress.yml' >> .env
docker compose up --build -d
```

Because this file supplies the server's remaining `egress` settings, leave an `egress` section out of `compose.config.yaml`. Any further Compose file that you use joins the `COMPOSE_FILE` line. Unset `COMPOSE_FILE` in your shell, where it would override `.env`.